**Q: Honestly, most of my team just opens Claude, asks a question and closes it again. I suspect we're missing most of what it could do for us. Am I right?**

Kate Hostetler, Senior Product Marketing Manager at Miro, would say so. In a Q&A with Anthropic about Claude Cowork, she described this as one of two adoption mistakes, the opposite of overbuilding. Some teams never really customize Claude to how they work and use it as a personal chatbot. They go without the shared skills, projects, scheduled tasks and artifacts that, in her words, "make it powerful." The consequence she sees is that those teams only ever get a fraction of the value.